How workflows compare with agents is the subject of a Claude Academy lesson that comes after several related ones. Three of them treat workflow types (parallelization, chaining and routing), one treats agents together with tools, and one treats environment inspection. Anyone building on the Claude API can find this group in the course "Building with the Claude API", in the module titled "Agents and workflows".